`filesystem.disabled` interacts with `filesystem.default`, the Anthropic Sandbox Runtime (srt) key that decides whether unlisted paths are writable. Setting `filesystem.disabled: true` ignores every filesystem list. Setting `disabled: false` wins over `filesystem.default: "allow"`. One platform detail applies to the `"allow"` value: on macOS, a path in the `denyWrite` list also holds through a linked folder.